**Almost identical is not enough for a Claude cache hit**

Two Claude API requests share a long system prompt, except that the first line of each contains a freshly generated request ID. Thousands of words after that line are the same, yet none of them can be reused from the cache. The damage runs from the first differing byte to the end, however small the difference is. This happens because prompt caching works as a prefix match: any byte change anywhere in the prefix invalidates whatever comes after it.